Accountants at Dana's firm see a picker in their Model Context Protocol (MCP) client full of labels such as `gl_export_files`. Dana, who wrote the server, considered renaming the identifier to something friendlier, but her own code looks it up by that string.

She can keep both. In MCP schema version 2026-07-28, a `ResourceTemplate` (a description of a family of server resources) has a required `name` intended for programmatic or logical use and an optional `title` intended for UI and end-user contexts. The `title` is optimized to be human-readable, even for people unfamiliar with domain-specific terminology.

```json
{
  "uriTemplate": "file:///{path}",
  "name": "gl_export_files",
  "title": "Ledger Exports"
}
```

The raw label appeared because of the fallback rule: when `title` is not provided, `name` should be used for display.